**I'm new to this. Our self-hosted Claude Managed Agents server uses Amazon Bedrock, and a teammate says the `model is not supported` error means it can't see what models exist. Where do I look?**

Your teammate is describing one of the possible causes. With `inference.provider` set to `bedrock`, the server finds a model newer than its release by reading Amazon Bedrock's model list. If it can't read that list, saving an agent with the model fails with `model is not supported`.

Check two things: the list permissions, and the server's `inference.list_models` setting. If you change a setting, restart your servers. You can also use the model without the list by adding a model entry to the server's settings.